Twenty items per page is what a caller gets when listing a Claude Tag Bundle's allowed and blocked hosts without specifying a page size. The size can go as low as 1 or as high as 100, which is the maximum. On the beta List Bundle Domains endpoint of the Claude API, the optional query parameter that controls this number is `limit`.